`current_role` and `previous_role` are optional, nullable string fields on the `claude_user_role_updated` activity in Anthropic's Compliance API feed (`GET /v1/compliance/activities`). That activity records a role change, an addition to the organization, or a removal from it, and a null value tells the membership cases apart. If `current_role` is null, the user was removed from the organization. If `previous_role` is null, the user was added to the organization.